At a marketing agency, a developer bundles several copywriting skills into one plugin and uploads it. The plugin's own name is unique, yet the request comes back with a `409`.

The Plugins API, available to Claude Enterprise organizations, returns `skill_name_taken` in `error.details.error_code` for this case. The plugin is in the library marketplace, and one of the skills it contains shares its name with a skill the organization already has. `error.details.skill_name` tells the developer which name collides.

Two fixes work. The developer can retry with an upload or a version that contains no skill of that name. Alternatively, the organization skill can be removed in claude.ai. The similar code `plugin_name_taken` is also a `409`, but it concerns the plugin's name, so read the code before choosing a fix.